**Who makes the Scaler plugin in the Claude marketplace, and what comes with it?**

Lex from SigmaStudioz makes it. The full name is "What If the Scaler Built This", and it appears among the plugins in the Claude marketplace on claude.com, where its page has an "Add to Claude" link. Under "What's included", that page shows a single item, a skill named `what-if-the-scaler-built-this`. The skill's description covers the same subject as the plugin's own: changing the scale of a plan before committing to it. Someone searching for it should expect the spaced, capitalized title for the plugin and the lowercase, hyphenated form for the skill.